A stack of seventh-grade responses sits on an assistant principal's desk, and nearly every one retells the short story from beginning to end. He asks what a writing task for this age should demand instead. Anthropic's `k12-lesson-plan-creation` skill, in the `anthropics/k12-teacher-skills` repository, lists non-negotiables for ELA lessons in grades 6–8.

The first is "analysis, not summary": the task requires an arguable claim that the text must be cited to support. A prompt that a retelling could satisfy would not meet it. The second is to pair a literary text with an informational one where possible, so the short story would be read alongside an informational piece if a pairing can be made. The third is a counterclaim in argument by grade 8, one year after the grade these students are in.